Logins for a ferry operator's crew-rostering agent are pasted into the first message of every conversation. The developer dislikes running this plumbing by hand and would rather have the platform hold the secrets and hand the right set to each run.

Claude Managed Agents, a beta API, has vaults for this. A vault stores credentials that Anthropic manages on the developer's behalf. Three steps replace the pasting:

1. Create a vault with `POST /v1/vaults`.
2. Put each secret in it with `POST /v1/vaults/{vault_id}/credentials`.
3. List the vault's ID in the session's `vault_ids`.

The third step is the one that connects storage to use: `vault_ids` is how a vault gets attached to a session. The operator's rostering sessions name the crew vault there. Raw HTTP calls for these steps send the header `anthropic-beta: managed-agents-2026-04-01`.